Port 8400 is the port to put a proxy in front of when you serve the console of a self-hosted Claude Managed Agents server over HTTPS. The proxy terminates TLS. This step matters for sign-in to the console, the server's browser interface, since signing in over plain HTTP works only at `localhost` or `127.0.0.1`.